Get Service Account is the Claude API endpoint that retrieves one service account by its ID. A service account is a named non-human identity within the caller's organization. The request uses the GET method, with the ID placed at the end of the path:

```
GET /v1/organizations/service_accounts/{service_account_id}
```

The call returns a `ServiceAccount` object. It requires an OAuth access token with the `org:admin` scope, and Admin API keys are not accepted.